At a community radio station, volunteer developer Marguerite has a Claude API assistant that sometimes needs a full timestamp for a log entry and sometimes only the clock time. She was about to write two separate Python helpers.

One tool function (a Python function that Claude can call for extra data) covers both. It accepts a `date_format` parameter so that Claude can request the time in different formats:

```python
def get_current_datetime(date_format="%Y-%m-%d %H:%M:%S"):
    if not date_format:
        raise ValueError("date_format cannot be empty")
    return datetime.now().strftime(date_format)

# Default format: "2024-01-15 14:30:25"
get_current_datetime()

# Just hour and minute: "14:30"
get_current_datetime("%H:%M")
```

Called with no argument, the function uses the default `"%Y-%m-%d %H:%M:%S"`, which is year-month-day hour:minute:second. Passing `"%H:%M"` returns just the hour and minute. Marguerite can test both calls directly in Python.